# How to add the Files API to a single-host Docker Compose server for self-hosted Claude Managed Agents

Suppose your self-hosted Claude Managed Agents server runs on one host with `store.backend: memory`, and you want the Files API. It's off until `files.store.backend` (`CMA_FILES__STORE__BACKEND`) names a place for file contents, because that setting has no default.

1. **Pick the backend.** The values are `azure`, `gcs`, `s3`, and `directory`. The three cloud values need `store.backend: postgres`, which leaves `directory` for this server. It's meant for servers on one host, which matches your setup.
2. **Create the directory first.** `files.store.directory.path` (`CMA_FILES__STORE__DIRECTORY__PATH`) takes the path of a directory that already exists.
3. **Edit the settings file.** Open `compose.config.yaml`, beside `docker-compose.yml`. Set `files.store.backend` to `directory` and `files.store.directory.path` to your path.
4. **Check turn capacity while the file is open.** On `memory`, the setting to look at is `limits.max_active_sessions` (`CMA_LIMITS__MAX_ACTIVE_SESSIONS`). It allows `64` sessions to run a turn at once by default, and `0` removes the limit. Leave `scheduler.max_concurrent_turns` (`CMA_SCHEDULER__MAX_CONCURRENT_TURNS`) alone. That setting, with a default of `128` turns per server and a minimum of `1`, works only with `postgres`.
5. **Restart and verify.** From the directory that holds the file, run:

```bash
docker compose restart cma-server
docker compose ps cma-server
```

Confirm that the second command shows `healthy`, because the restart succeeds even when the server can't start.